**Installing and maintaining Claude Code with WinGet**

People who manage their software with WinGet can get Claude Code the same way, provided they take care of updates themselves. New features and security fixes don't arrive automatically with this method, so `winget upgrade Anthropic.ClaudeCode` needs to be run from time to time. The first installation uses the same package name, in `winget install Anthropic.ClaudeCode`. For background updates with no manual step, the native install is the method that provides them.